"Last verified", in the freshness guide of the legal-builder-hub plugin (Anthropic's claude-for-legal repository), does not mean last edited or last commit. It is the last time the author opened the URLs listed in `verified_against` and confirmed the skill's bundled references still reflect what those pages say. If a bundled PDF is an old version of 16 CFR 312 and the current eCFR shows different text, verification failed. The author should update the references and push a new commit, or update `last_verified` only once the references match again.